The Axe Accessibility plugin from Deque, listed in the Claude marketplace, has five included parts. One is the Axe MCP Server, which the listing marks as running on the user's own computer. The other four are skills, each with a description of when it should be used: `mcp-audit`, `mcp-generate-instructions`, `mcp-setup` and `mcp-usage`.